**Q: Checking my notes on the Zoom Meeting SDK: some getters don't match their interface names, such as the ones for immersive view and real-name authentication. True?**

True, both differ. In the Zoom plugin's singleton hierarchy guide (anthropics/knowledge-work-plugins), `ICustomImmersiveController`, which handles immersive view and scenes, is obtained with `GetMeetingImmersiveController()`. It has a Level 3 helper, meaning a sub-feature object one step below the controller, called `ICustomImmersivePreLayoutHelper`.

`IZoomRealNameAuthMeetingHelper`, which handles China real-name authentication, is obtained with `GetMeetingRealNameAuthController()`, so the getter says "Controller" where the interface says "Helper". Both interfaces are Windows-only and sit directly under the meeting service, `IMeetingService`.